**Generic factory for the Anthropic PHP clients**

*Experienced PHP dev here. I planned a factory that looks up a class name from config and calls `new` on it, so we can switch Claude providers. Does that work across all four clients?*

Only for two of them. `Anthropic\Client` and the Amazon Bedrock `MantleClient` are created with `new`. `Vertex\Client` (Google Vertex AI) and `Foundry\Client` (Microsoft Foundry) have private constructors, so they come from the static `fromEnvironment()` method instead. Your factory needs a branch per provider:

```php
use Anthropic\Client;
use Anthropic\Bedrock\MantleClient;
use Anthropic\Vertex;
use Anthropic\Foundry;

$direct = new Client();
$bedrock = new MantleClient(awsRegion: 'us-east-1');
$vertex = Vertex\Client::fromEnvironment(
    region: 'global',
    projectId: 'my-project-id',
);
$foundry = Foundry\Client::fromEnvironment(
    baseUrl: 'https://<resource>.services.ai.azure.com/anthropic/v1',
);
```

The arguments differ by provider too, so a uniform call wouldn't fit even without the private constructors.